Success criteria for a Claude customer support chatbot are the measurable benchmarks and goals that show whether the bot is working. They are defined together with the support team before building starts, alongside detailed written evaluations. The criteria fall into two groups. One group scores how successfully Claude performs its defined tasks, with metrics such as query comprehension accuracy, topic adherence and escalation efficiency. The other group scores the business impact of using Claude for support, with metrics such as deflection rate, customer satisfaction score and average handle time.